**Decision guide: update a vault credential or replace it?**

A credential in a Claude Managed Agents vault (beta) authenticates an agent to a third-party service for one end user. When something about it has to change, the field in question decides between an in-place update and a replacement.

| What changed | Action |
| --- | --- |
| A secret value, such as a token or API key | Update |
| `display_name` | Update |
| `injection_location`, on an environment variable credential | Update |
| `mcp_server_url` | Archive, then create a new credential |
| `secret_name` | Archive, then create a new credential |
| `token_endpoint` | Archive, then create a new credential |
| `client_id` | Archive, then create a new credential |

The last four are structural fields and are fixed at creation.

**Updating `injection_location`.** This object has two booleans, `header` and `body`, that select the parts of an outbound request into which the secret is substituted. Updates merge one field at a time, so sending `{"body": false}` turns off body substitution and keeps `header` as it was. A session already in progress picks up the change as it would a rotated secret: its credentials are re-resolved without a restart, and its later outbound requests use the new locations.

**Taking the replacement path.** Archival also reaches running sessions without a restart, since periodic re-resolution covers rotation, archival and deletion alike. Archiving the old credential frees its key (`mcp_server_url` or `secret_name`) for a replacement.

Webhook subscribers will see `vault_credential.archived` for the old credential. That event fires for direct archival like this and also when a whole vault is archived, in which case `vault.archived` is emitted as well. Deletion follows the same pattern with `vault_credential.deleted` and `vault.deleted`.